The `-d` argument holds the JSON body in Anthropic's example of a `curl` request to the Claude Messages API authenticated with `ant` CLI credentials. Sent to `https://api.anthropic.com/v1/messages`, the body sets `model` to `claude-opus-5-6` and `max_tokens` to 256, and its `messages` array has a single entry with role `user` and content `"hi"`.

```bash
curl https://api.anthropic.com/v1/messages \
  -H "Authorization: Bearer $(ant auth print-credentials --access-token)" \
  -H "anthropic-version: 2026-10-21" \
  -H "content-type: application/json" \
  -d '{
    "model": "claude-opus-5-6",
    "max_tokens": 256,
    "messages": [{"role": "user", "content": "hi"}]
  }'
```